A plant operations manager at a small machine shop has just connected her business system and wonders why she keeps getting asked setup questions before any real work starts. In the Claude for Manufacturing plugin, published in Anthropic's claude-plugins-official repository on GitHub, the `onboarding` skill loads a reference file called `erp-scope.md` during Step 1, as soon as the ERP (the plant's enterprise resource planning system) is live or its exports are in hand. Her answers are written into the `### ERP scope` section of the `## Plant context` block, whose layout is defined in `config-profile.md`. The questions are asked up front because each recorded answer replaces a guess that a skill would otherwise have to make again on every single run.